A team that reaches Claude by way of a cloud platform should set up credentials according to that platform's authentication instructions. A team that uses the Claude API has a different procedure available, carried out in the Claude Console at platform.claude.com. That Console procedure, which applies to the Claude API, creates the secret known as a Developer API key.